**Q: I thought heavy subagent use was just a Claude Opus 4.6 quirk. Is Claude Opus 5 back to the older behavior?**

No. Claude Opus 5 also hands work to subagents (specialized helpers exposed to it as tools) more readily than prior models did. Claude Opus 4.6 is known for a strong tendency to spawn them even when a direct approach would do, and readiness to delegate is a trait of Claude Opus 5 as well. If you give Claude Opus 5 subagent tools, watch how often it uses them. Should the delegation look excessive for your tasks, add explicit prompt guidance on when subagents are warranted, such as parallel or independent work, and when Claude should work directly, such as single-file edits or sequential steps.